The Anthropic Python SDK needs a token provider to authenticate a Google Cloud workload through Workload Identity Federation: a function that returns a fresh Google identity token as a string, which the SDK exchanges for a Claude API access token. The token's audience should equal the one in the federation rule, `https://api.anthropic.com` here. Building a transport request and handing it, with the audience second, to `fetch_id_token` does this:

```python
import google.auth.transport.requests
import google.oauth2.id_token

AUDIENCE = "https://api.anthropic.com"


def fetch_google_identity_token() -> str:
    request = google.auth.transport.requests.Request()
    return google.oauth2.id_token.fetch_id_token(request, AUDIENCE)
```